The first-party Claude API sets the pattern that Claude Platform on AWS follows for models. A new model typically launches on the AWS offering the same day, though "typically" is not a guarantee for every launch. Deprecation and retirement dates come from the Claude API's lifecycle schedule. Context-window sizes, which are per-model limits, are identical on the two platforms.